Box, the cloud file storage service, often contains the "source of truth" brand guides as PDFs or Word documents, according to the search strategies of Tribe AI's Brand Voice plugin. The plugin's discover-brand skill searches Box for folders named "Brand Guidelines", "Marketing Assets", "Brand Kit", "Style Guide" and "Sales Collateral". Its document queries include "brand guide", "messaging document" and "brand standards".